**Open in New Tab, Open in New Window, and `/fork`**

**Claude Code: Open in New Tab** and **Claude Code: Open in New Window** are Command Palette commands in the Claude Code VS Code extension. Either one lets you work on another task in parallel with your current conversation. The `/fork` command has a different job: it lets you try a second approach with the same conversation history. Type it in the prompt box once Claude has finished responding:

```text
/fork
```